**Managing cost before more developers adopt Claude Code**

An engineering team that has configured Claude Code for a large repository and plans to extend it to more people has a cost factor to consider: how many tokens Claude Code uses is influenced by how big the codebase is. Reviewing that relationship is a sensible step once the repository configuration is done. The control available ahead of a wider rollout is a spend limit, which can be put in place before the expansion happens.